Delegation, Description, Discernment, and Diligence are four terms that Claude Academy teaches together as a way of collaborating with AI. Taken as a set, they form the 4D framework. A learner meets this framework in AI Fluency: Framework and foundations, which belongs to the "Build your AI fluency" part of the "Claude for personal use" collection.